**Do I resend the model and system prompt with each session?**

Coming from plain API calls, where every request carried all of that. What does a Claude Managed Agents session request look like in C#?

**Answer.** The model, system prompt and tools are defined on the agent, which is persistent. A session points at that existing agent and at an existing environment by their IDs:

```csharp
using Anthropic.Models.Beta.Sessions;

var session = await client.Beta.Sessions.Create(new()
{
    Agent = agent.ID,
    EnvironmentID = environment.ID,
    AsyncTools = new BetaManagedAgentsSessionAsyncToolsEnabledParams(),
});
```

Here `agent` and `environment` are objects you created earlier; in a real service you would load their stored IDs. The method is in beta and adds its beta header itself. If the session needs a `Budget`, include it in this call, because one can't be added after creation.